Hannah is a frontend developer on a Zoom App for fitness classes. After a user signs in, she plans to save the credentials that Zoom returns in the browser so that the page can reuse them after a reload.

The Zoom Apps security guide in the partner-built Zoom plugin (anthropics/knowledge-work-plugins) rules this out: "Never store tokens in the frontend (localStorage, sessionStorage, cookies)." All three browser locations are excluded, so switching from localStorage to a cookie doesn't fix the design. OAuth tokens belong on the server, and "Tokens stored server-side (never in frontend)" is an item on the guide's Marketplace security review checklist.

Hannah should move token handling to the backend. The guide's server-side options are Redis, an encrypted session, Firestore or DynamoDB, and an encrypted database, chosen according to how the app is deployed.